**I'm writing my own stream parser for the Claude API and only handle content events. Is there a dedicated refusal event I should add?**

What you need to handle is `message_delta`. In a streamed response, that event's `delta` carries `stop_reason` along with `stop_details`, the object holding the refusal's `category` and `explanation`. When the `stop_reason` in that `delta` equals `"refusal"`, the request was declined.

A parser limited to content misses this entirely, since a refusal is a 200 response and may follow blocks you've already received. Treat those earlier blocks as incomplete and discard them. Hold off on executing any streamed `tool_use` block until you've seen the stop reason, because a refusal can come after a complete one.